A retired nurse serving on a grant review committee can judge a health program well but finds balance sheets hard to read. She asks what she would actually see if the committee used Grant Guardian, the Patrick J. McGovern Foundation's tool that applies Claude to nonprofit financial reviews. One user's account appears in the foundation's Claude Enterprise case study. Sabra Williams, IT Manager at the United Way of Greater Philadelphia and Southern New Jersey, said: "You simply upload a nonprofit's financial documents, and Grant Guardian automatically generates a financial report that's easily interpretable to all, even those without an extensive finance background." By Williams's description, the user's step is uploading the documents, and a reviewer like the nurse then reads the generated report.